A bakery owner has run three bursts of social posts over the past year. Each time she started from a blank page, and each time the plan was gone by the next conversation. She wants her posting to pick up where it stopped.

The social-content-engine skill in Anthropic's Small Business plugin, published in the GitHub repository anthropics/knowledge-work-plugins, is built around a standing content calendar: a running record of posts that survives between sessions. The skill's calendar reference says this calendar is what makes the work "a content operation rather than a one-off campaign." Its instruction to Claude is short: "Extend it; do not rebuild it." When the baker comes back a month later, the skill has Claude open the calendar that already exists and add to it instead of drawing up a fresh plan.